The artifact list in a Claude data export gives a link to each artifact. It can also carry details such as title, description, type, dates, view counts, and how many people each artifact is shared with. The export omits artifacts' text, files, comments, and earlier versions, along with files uploaded to artifacts. Artifacts' saved data is being removed from exports, though an export may still include it until that change reaches the user.